**Q: My Python log for failed Claude batch items only says "errored". How can I tell whether my own input was at fault?**

Look at the error object nested inside the result. With the Anthropic Python SDK, a failed request in the Message Batches API exposes its error at `result.result.error.error`. The attribute name `error` appears twice in a row, and that repetition is correct. When the object's `type` equals `"invalid_request_error"`, the request failed validation, so you must fix it before you retry it.

```python
for result in client.messages.batches.results(message_batch.id):
    if result.result.type == "errored":
        api_error = result.result.error.error
        if api_error.type == "invalid_request_error":
            print(f"[{result.custom_id}] Validation error - fix request and retry")
```

Logging `api_error.type` beside `result.custom_id` shows which inputs need editing.